**I counted the same request twice with `cache_control` set. Shouldn't the second call have used the cache?**

No cache was involved in either call. The Claude API's token counting endpoint, `messages/count_tokens`, lets you include `cache_control` blocks, the markers used for prompt caching (which caches prompt prefixes to cut cost and latency on repeated prompts). Accepting the blocks is as far as it goes. The endpoint works out its estimate without any caching logic, so your first count stored nothing and your second count had nothing to read. Prompt caching occurs only during actual message creation. In practice, you can count a request that already carries its `cache_control` blocks, but treat the returned `input_tokens` as an estimate made with caching left out.